**What the Signeasy plugin shows about contracts**

The Signeasy plugin for Claude, as its Claude marketplace listing describes it, shows contracts in three states: those that need the user's action, those that are waiting on others, and those that have been completed. It also gives what the listing calls "quick visibility into who has signed and who is still pending". The stated aim is that users can stay on top of contract workflows without switching tools.